**Q: I'm new to Claude Desktop at my agency (Claude for Government) and would love to add my own reusable instructions for Claude. I've also got a skill file that a teammate sent me. Where do I start?**

What you're describing is a skill, a set of instructions that Claude loads when a task matches it. You can add one only if your administrators let members create skills.

When that's allowed, open **Plugins > Skills** (**Customize > Skills** on earlier versions) and click **Add**. Select **Create a plugin** to write a skill, or **Upload plugin** to bring in your teammate's file. Claude Desktop versions earlier than 19.39161.0 call these **Create a skill** and **Upload skill**.

A third route skips the menu: while working on a task, ask Claude to save the workflow as a skill.